**Why an Admin API key cannot archive a service account**

An administrator who tries to archive a Claude API service account (a named non-human identity in the organization) with an Admin API key is using a credential type that the operation does not take. What works is an OAuth access token scoped to `org:admin`. That rule belongs to the beta Archive Service Account endpoint, reached with a POST to `/v1/organizations/service_accounts/{service_account_id}/archive`.